If `expires_at` is missing entirely from Claude Files API file objects, as opposed to being `null`, the request is using the beta shapes. The stable shapes always include this expiration field and use `null` to mean no expiration. They also let you leave `Content-Type` off the uploaded file part and have the type detected, whereas the beta behavior requires it. What selects the beta behavior is sending the `files-api-2025-04-14` header.